**Sampling in the Model Context Protocol**

Sampling is a feature of the Model Context Protocol (MCP) that lets an MCP server request language model calls through the client connected to it. Because the call goes through the client, the AI costs and the complexity move from the server to the client. Sampling is one of the core features taught in the Claude Academy course "Model Context Protocol: Advanced topics".